**`CLAUDE_ENV_FILE` and PowerShell commands**

`CLAUDE_ENV_FILE` is the mechanism through which Claude Code hooks persist variables. Commands that Claude runs in the PowerShell tool, the preview feature for native PowerShell execution, receive those persisted variables. Delivery is subject to certain conditions rather than guaranteed in every case, and it requires Claude Code v2.1.296 or later.